Replies that appear all at once in the Chat SDK × Claude Managed Agents quickstart, with no `event_start` ever received, can point to an organization setting rather than a bug in the code. The app keeps functioning in that state; `event_deltas` is simply ignored without any error, so nothing streams. The quickstart's `skill.md` traces this to the rollout of the 2026-07-01 update, during which the feature was switched on one organization at a time. The gated feature is token-preview streaming.